An operations manager at a logistics company is drafting a quarterly plan with her AI assistant and keeps stopping to open the capacity spreadsheet, check whether it is current, and see whether anyone has approved it. She wants the assistant to fetch that information itself. Rockhopper MCP, listed in the Claude marketplace, is built for this. It connects a team's governed spreadsheets, presentations and documents to an AI assistant. Through that connection the assistant can pull three things about a critical file while the user keeps working: the latest version, the change history and the approval status. The files in question are the ones enrolled in the team's Rockhopper workspace.